How much the Anthropic Java SDK logs about its work with the Claude API depends on a value in the environment. Basic logging comes from `info`, and a developer who finds that output too sparse while tracking down a problem can choose `debug` for more detail. Either value goes into one environment variable, `ANTHROPIC_LOG`. The verbose setting looks like this:

```bash
export ANTHROPIC_LOG=debug
```